**Some of our tests were already failing on the old runtime. My understanding is that the code-modernization plugin's progress pane won't count those against the upgraded module. Correct?**

Correct. In an uplift, the same-stack way of working in this Claude Code plugin, the live progress pane sets each module against the baseline, which is what the tests did on the old runtime. Failures that the baseline already had are not called worse. The pane uses two phrases for the comparison. "Matches baseline" means every test that passed on the old runtime still passes and none is missing. "Worse than baseline" means the module has more failures than it had in the baseline.